**Verbatim quote check (Claude Managed Agents, beta)**

A verbatim quote check is application code that confirms each quote cited in an answer appears word for word in the cited document. It calls no model, which makes it acceptable for a Claude Managed Agents agent that answers one question at a time, where model-based re-checking is discouraged on cost grounds. Other checks that run purely in the developer's code are fine for the same reason. An answer that fails can be returned to the same session, a few times at most.